**Q: I assumed every account plan from the Common Room plugin includes a fresh news search. Doesn't it always hit the web?**

A: It does not. The `generate-account-plan` command labels web search as supplementary and tells Claude to skip it when Common Room's data on the account is rich. A search happens in two situations only: the Common Room data is thin, or the user asks for one. When it does run, the scope is company news from the last 30 days, covering funding, acquisitions, product launches, leadership changes and competitive moves. If you want news on a well-documented account, request the search, since rich data otherwise leads to it being skipped.